**Q: When would I reach for fto-triage in the ip-legal plugin?**

The fto-triage skill in the ip-legal plugin of Anthropic's claude-for-legal repository is written for three situations. The first is when a product, process or feature is being evaluated for blocking patents. The second is when someone asks whether anything stops a launch. The third is when you want a claim-chart first pass, meaning an element-by-element comparison against patent claims, for the most plausible patents before patent counsel reviews the matter. In each case the result is a freedom-to-operate (FTO) triage, a structured first look rather than an FTO opinion, and the skill never concludes that a product is clear to launch.